`mcp-tunnel` is the Kubernetes Secret in which setup stores the certificate authority (CA) and server certificate for a Helm install of the Claude Enterprise MCP tunnel stack. Four more Secrets can exist: `tunnel-connect` has the connect token, `tunnel-setup` the setup token, `tunnel-ca` your own CA, and `tunnel-tls` your own server certificate. Replacing a connect token or your own CA changes a name, so list what the namespace holds:

```bash
kubectl -n mcp-tunnel get secrets
```